**Timeline: one reminder across successive requests of a Claude agent loop**

This timeline follows a turn-scoped system message, meaning a `role: "system"` message with `"clear_at": "next_user_message"`, through a Messages API conversation with `claude-opus-5-6`. The feature is in beta and needs the `mid-conversation-system-clear-at-2026-08-21` header. The task is to fix a failing test, and the reminder reads "Request independent reads in one turn."

**The request that introduces it.** The array holds the user's task at index 0, an assistant turn calling `read_file` at index 1, and the tool result at index 2. The reminder is `messages[3]`, the final entry. Nothing from the user follows it, so the model receives its text.

**The next request.** `messages[4]` is an assistant turn with a thinking block and two more `read_file` calls. `messages[5]` is a `user` message made up entirely of `tool_result` blocks, which is enough to clear `messages[3]`. The cleared entry keeps its place, so everything ahead of the thinking block in `messages[4]` is the same as before, but the model no longer gets the reminder's text. Two new turn-scoped messages close the array: another copy of the reminder at `messages[6]` and "The shell exited with status 137." at `messages[7]`. Both render, in that order.

The prompt-cache breakpoint for this request sits on the last `tool_result` block of `messages[5]`, the user message ahead of the two system messages:

```json
{
  "type": "tool_result",
  "tool_use_id": "toolu_03",
  "content": "...",
  "cache_control": { "type": "ephemeral" }
}
```

**Every request after that.** `messages[3]` never comes back into view. From the request where the later user message first appeared onward, it renders nothing and adds no input tokens, while still being sent as part of `messages`. Indexes 6 and 7 reach the same state when the next user message arrives.